Grace administers the gateway her company's developers use with Claude Code, and she has set spend limits on it. Developers who hit a limit keep messaging her with the same questions: which cap was it, and when can they work again?

Claude Code 2.1.225 (August 8, 2026) added gateway spend-limit support to the usage warning. With it, the limit-reached message named the cap, gave its reset time, and included the operator's message. As the operator, Grace gets her own words in front of the developer at the moment the limit is hit.

There is one requirement that is easy to miss: the gateway itself has to be on 2.1.225. Updating the developers' copies of Claude Code is not enough, so Grace should upgrade the gateway too.